Two treasury analysts both need blockchain addresses added to Tres Finance. One keeps hers in an Excel workbook, while the other has five addresses scribbled in a notes app and no file at all. Each wonders whether the process suits how they keep their data.

Both are covered by the on-chain flow of the tres-wallets-upload skill in the TRES Finance plugin for Claude Code. In Step OC-1, Claude is told to ask about the input method with the `ask_user_input_v0` tool:

```
question: "How would you like to add your wallets?"
options:
  - "Upload a file (CSV or Excel)"
  - "Enter manually in a table"
type: single_select
```

Claude waits for the answer and then moves to the matching option in Step OC-2, where the wallet data is collected. The first analyst chooses the file upload and the second chooses manual entry.